At a company that makes a research assistant for engineering firms, a developer added one firm's key but pasted the wrong customer identifier. Attaching the key now fails with `key_profile_mismatch`.

This error can occur when a platform offering Enterprise Frontier Safeguards (EFS) on Claude Platform attaches a customer's key. The developer inspects the external key's `user_profile_id` field. Its name differs in some SDK languages: `userProfileId` in Java, `userProfileID` in PHP, and `UserProfileID` in C# and Go.

Two conditions decide whether the key can be replaced. The `user_profile_id` value has to be wrong or missing, and no workspace can be using the key. When both hold, the developer can delete the external key and then add the engineering firm's key again, this time with the right user profile ID.